After a caller reconfigures, enables or disables a telemetry destination in the Claude API, the previously recorded delivery results are not reset. New delivery results, for their part, do not move the destination's `updated_at` value. Both rules apply to the delivery health fields of the beta Telemetry Destinations endpoints, defined by `BetaTelemetryDestinationDeliveryHealth` and, for one signal of a destination, `BetaTelemetryDestinationSignalDeliveryHealth`.